A Ruby app that helps podcasters plan episodes throws away its saved transcript the moment the history is reported as condensed. One day a season's worth of notes vanishes, with nothing in its place.

The app uses threshold compaction in the Claude Messages API (beta, header `compact-2026-01-12`) with `pause_after_compaction` enabled on the `compact_20260112` edit. A pause doesn't prove that a summary exists: the API pauses even when it writes none. The `compaction` block is still there, but its `content` field (`Content` in C# and Go) is empty. The empty value depends on the language:

| Language | Empty value |
| --- | --- |
| JSON | `null` |
| Python | `None` |
| Ruby | `nil` |
| Java | `Optional.empty()` |
| Go | `""` |

The Ruby app should test the block's `content` for `nil` before discarding anything, and keep the original messages when it continues from such a pause.